**What comes before creating profiles if we provide ZDR or Enterprise Frontier Safeguards?**

I was about to loop over our customer table and create one Claude user profile per row.

**Answer:** Hold off until you've classified your offerings. On Claude Platform, two situations call for this step first: offering end customers Enterprise Frontier Safeguards, and offering them zero data retention (ZDR) on certain models. In either case you classify each offering, and the classification sets how many user profiles you need. User profiles are what let Anthropic tell end customers' requests apart, so get the count from the classification before writing that loop. Your account team can tell you whether the ZDR condition covers the models you offer.